The `max_tokens: 1` workaround was the older way to pre-warm the Claude API prompt cache, that is, to write the cache before the first real request. Its replacement is `max_tokens: 0`, which leaves no single-token reply to discard, bills no output tokens and makes the intent unambiguous. A Python SDK pre-warm now looks like this, with `SYSTEM_PROMPT` as the shared prompt:

```python
client.messages.create(
    model="claude-opus-5-6",
    max_tokens=0,
    system=[{
        "type": "text",
        "text": SYSTEM_PROMPT,
        "cache_control": {"type": "ephemeral"},
    }],
    messages=[{"role": "user", "content": "warmup"}],
)
```

The normal cache-write charge still applies, and thinking and effort should match the real traffic.